Mindsets, access, and task success are the three parts of a framework that Anthropic offers for measuring AI Fluency in an organization. Anthropic calls the framework simple and lists it as something attendees would learn in a session about looking past usage numbers. The listing is on the page for its webinar "Measuring AI Fluency at Your Organization," dated October 13, 2026.